Which Claude models share one set of rate limits can't be read reliably from a group's label. In Anthropic's sample Rate Limits API response, `claude-opus-4-5`, `claude-opus-4-5-20251101`, `claude-opus-4-6`, `claude-opus-4-7` and `claude-opus-4-8` sit together in "Claude Opus 4.x". In the same response, `claude-opus-5-6` is grouped with `claude-opus-5-5` beneath a label that reads only "Claude Opus 5.5". Each entry's `models` array gives the membership. The label, which is meant for display only and might change, is the group's `display_name`.